The handover note for a sports recap writer on the Claude API says only "reworded the system prompt", and its next maintainer has no idea why that helped or what remains to try.

A `/claude-api hillclimb` run, which tunes an app against a fixed eval, closes with a more useful report. It is specific about why each applied change helps, and a line like the one above is not enough. It also lists the concrete levers still on the table without waiting to be asked, for example:

- `effort=medium` looked promising on latency, but the prompt wasn't re-tuned for it
- a tool description is still vague
- the judge, the model grading outputs, could move to `claude-sonnet-5-6`

Ideas that seemed to need a bigger change than the agreed target allowed belong on that list too.